Before spending a week refactoring a chess-coaching bot, a developer wants evidence that there is a problem at all. Her worry is preserved thinking, under which a `thinking` block is valid only while the `system` prompt, `tools`, and earlier messages stay unchanged. The first step of a Claude Code subcommand answers her question. From the repository that builds her Claude Messages API requests, she runs `/claude-api preserved-thinking-migration`.

Step 1 of 5, called Scope, checks whether the integration is affected. It then sends three test requests to confirm that the API reports an edit made on purpose. Those three are real Messages API requests billed at the model's normal rates, and the `claude-api` skill states the cost and asks for her approval before sending them. Find, Measure, Fix, and Report follow.